A Claude Code mod whose picture needs to appear in the Desktop app, in iTerm2, or inside tmux has to pass the picture data rather than its location on disk. In those environments, a file path produces the element's `alt` text in place of the picture. The author encodes the picture as base64 and passes it to the `Image` element in `source.png` or `source.rgba`, instead of putting a path in `source.file`.